A team that reaches Claude through a Foundry resource fetches its file metadata from a `services.ai.azure.com` host, with `/anthropic` placed before `/v1/files` in the path. The key is sent in a header named `api-key`, next to the version header:

```bash
curl https://$ANTHROPIC_FOUNDRY_RESOURCE.services.ai.azure.com/anthropic/v1/files \
    -H 'anthropic-version: 2026-10-21' \
    -H "api-key: $ANTHROPIC_FOUNDRY_API_KEY"
```

This is how the beta Files API's List Files endpoint (`GET /v1/files`) is invoked on Microsoft Foundry.